Priya maintains the assistant panel in her company's scheduling app. A connected server asks users for contact details, and some of them press the "No" button. Her code currently replies with an empty form, which gives the server no sign that the person refused.

The Model Context Protocol (MCP) has a dedicated answer for this case. In elicitation, the mechanism by which an MCP server asks a user for information through the client, `action: "decline"` means that the user explicitly declined the request. Clicking "Reject", "Decline" or "No" are typical examples in the 2026-07-28 specification. The `content` field is typically omitted, so Priya's client can return:

```json
{
  "action": "decline"
}
```

This works for both form mode and URL mode requests. It differs from `"cancel"`, which covers a user who dismissed the request without making an explicit choice.